An associate at a private credit fund spends most of her week reading and writing: a seller's offering document on Monday, a folder of diligence files on Wednesday, a memo by Friday. She wants to see how an AI system copes with that kind of paperwork in practice.

Anthropic's webinar "Claude for Investing Teams" addresses that question. It starts from the premise that "Investing runs on documents" and names them: CIMs (confidential information memoranda), data rooms, filings, models, memos and LP letters (letters to limited partners). The session shows investment professionals at private-markets firms how Claude handles that work across the workflows that deal teams run every day.

The webinar is available on demand, so she can watch it between deals at claude.com/resources/webinars/claude-for-investing-teams. Its featured speakers are Peter Nolan and Jonathan Kim of Anthropic and Victoria Yeow of Apollo.